**Q: How does the Claude Code GitLab plugin actually talk to GitLab? I'm assuming it goes through an official GitLab interface.**

That assumption is right. The GitLab plugin in the Claude plugin marketplace uses GitLab's official MCP API, MCP being the Model Context Protocol. Its marketplace listing says that this API provides "reliable, native access to the platform." Claude Code reaches GitLab through that integration when you use the plugin to work with repositories, merge requests, pipelines, issues or wikis.